For an online cooking workshop, Sofia wants three live touches on the page: typed questions appearing in a side panel, a small badge while the class is being saved for replay, and the chef's words shown as text under the video.

Her app uses the Zoom Video SDK for Web, where each touch has an event. `chat-on-message` fires when a chat message is received, `recording-change` when the recording state changes, and `caption-message` when transcription text is received. According to the event-handling guide of the partner-built Zoom plugin, in Anthropic's knowledge-work-plugins repository, a caption payload with `done=false` is a partial result and `done=true` is a final one. The helper functions below are the app's own.

```javascript
client.on('chat-on-message', (payload) => {
  addChatMessage(payload);
});
client.on('recording-change', (payload) => {
  if (payload.state === 'Recording') {
    showRecordingIndicator();
  } else {
    hideRecordingIndicator();
  }
});
client.on('caption-message', (payload) => {
  updateTranscription(payload);
});
```